`client.messages.count_tokens`, combined with Python's built-in `open`, prints a file's Claude token count in a few lines. The script below uses the Anthropic Python SDK to create a client, send the contents of `CLAUDE.md` as one user message, and print `input_tokens` from the response. The figure applies to `claude-opus-5-6`; since counts are model-specific, swap in whichever model ID will handle inference.

```python
from anthropic import Anthropic

client = Anthropic()
resp = client.messages.count_tokens(
    model="claude-opus-5-6",
    messages=[{"role": "user", "content": open("CLAUDE.md").read()}],
)
print(resp.input_tokens)
```